Agent Skills, the reusable capabilities that Anthropic offers for Claude in the form of files and folders, can be combined for multi-step workflows. The user does not have to pick which skill applies at each step. Anthropic describes the behavior this way: "Claude uses what's needed, when it's needed—no manual selection required." More than one skill can therefore contribute to a single workflow.